Filling a detail panel for a skill

An administrator named Tomas wants his team's admin screen to show a skill's name, its newest version and when it last changed. He has been copying these details by hand into a spreadsheet.

One call to the Claude API's beta Get Skill endpoint, `GET /v1/skills/{skill_id}`, can supply them. It returns a `BetaSkill` object, and its example 200 response has seven fields: `id`, `created_at`, `display_name`, `latest_version_id`, `source`, `type` and `updated_at`.

```json
{
  "id": "skill_01JAbcdefghijklmnopqrstuvw",
  "created_at": "2024-10-30T23:58:27.427722Z",
  "display_name": "display_name",
  "latest_version_id": "latest_version_id",
  "source": {
    "type": "custom"
  },
  "type": "skill",
  "updated_at": "2024-10-30T23:58:27.427722Z"
}
```

Tomas can map `display_name` to the title, `latest_version_id` to the version line and `updated_at` to the last-changed line of his panel.